**I'm mocking the response from enabling a Claude API key for my tests. Are `created_by`, `principal` and `scope` plain ID strings?**

They are nested objects in the example `APIKey` object returned by the Claude API's Enable API Key endpoint (`POST /v1/organizations/api_keys/{api_key_id}/enable`). This excerpt shows the relevant fields:

```json
{
  "id": "apikey_01BcDeFgHjKmNpQrStUvWxYz",
  "created_by": {
    "id": "user_01WxYzAbCdEfGhJkMnPqRsTu",
    "type": "user"
  },
  "key_type": "user",
  "principal": {
    "type": "user_actor",
    "user_id": "user_01WxYzAbCdEfGhJkMnPqRsTu"
  },
  "scope": {
    "type": "workspace",
    "workspace_id": "wrkspc_01AbCdEfGhJkLmNpQrStUvWx"
  }
}
```

The key's own `id` begins with `apikey_`, and `key_type` is the string `"user"`. Watch the naming when you build the mock: `created_by` holds the user under `id` with type `"user"`, while `principal` uses `user_id` with type `"user_actor"`. The `scope` object has type `"workspace"` and a `workspace_id` beginning with `wrkspc_`.